Priya runs legal operations at a logistics firm, and the last risk register she received for an AI tool had a dozen rows that could have described any software. She wants the next one to tell her what could go wrong with this particular system.

The aia-generation skill, part of the ai-governance-legal plugin in Anthropic's claude-for-legal repository, drafts AI impact assessments with that standard built in. Each risk it lists must be "specific and tied to the design" of the system being assessed. The same bar applies in the PIA skill, which handles privacy impact assessments. On quantity, the skill tells Claude: "Aim for 2-5 real risks, not 12 padded ones."

Priya starts an assessment by describing the system:

```
/ai-governance-legal:aia-generation "AI résumé screening for HR"
```

The result is a draft for attorney review.